An engineer on a genome-assembly assistant wants to tell Claude how far a long job has come. She searches Anthropic's documentation, finds "Progress updates between tool calls" on the Thinking page and in the model migration guidance, and sees nothing about sending job status.

The same term has two meanings on Claude Platform. Under that heading, a progress update is Claude's own note, written between tool calls. The heading matters for display: on some models, text before a tool call can come back as a `thinking` block that is empty at the default `thinking.display`.

What she needs belongs to async tools on the Messages API, which need no beta header of their own. There, a progress update is a result that the application sends for a call that is still running:

```json
{ "type": "tool_result", "tool_use_id": "toolu_05", "status": "running", "content": "12 of 30 contigs assembled so far" }
```